**Q: Suppose my signature lands a bit too high on the page. Am I stuck with it once `/pdf-viewer:sign` has placed it?**

You aren't. The `/pdf-viewer:sign` command of the PDF Viewer plugin, found in Anthropic's anthropics/knowledge-work-plugins repository, includes a verification step after placement. Claude is told to follow up with `get_screenshot` of the page that received the signature image and to show you the result. If the position needs to change, the command has Claude adjust it through `update_annotations`. A signature that sits too high can therefore be moved after you have seen it in the screenshot.